**API key, OAuth, and no sign-in**

API key, OAuth, and no sign-in are the three sign-in options that Claude supports for an MCP server. An API key is a long password for the server; it blocks outsiders and takes less setup than OAuth. OAuth is a standard that lets each person sign in with their own account, so it blocks outsiders and also tells the server who each user is. No sign-in leaves the tools available to anyone who has the server's URL, and it suits only servers whose tools are all safe for anyone on the internet.